**Does server-side fallback work with every model?**

*I've been treating server-side fallback as universal. We're adding Claude Haiku 5.5 for a streaming feature and planned to reuse the same setup.*

That plan won't carry over, because Claude Haiku 5.5 doesn't support server-side fallback, the option in which the API itself retries a refused request on another model.

What remains for Claude Haiku 5.5 is client-side fallback, where the SDK performs the retry, and on this model it retries only some of the refusals in a stream. The Client-side fallback reference lists them per SDK. Your Messages API handler therefore still has to deal with a stream that ends with `stop_reason` `"refusal"`: replace the partial text with a message and remove the declined turn from the history.